An agent on Claude Haiku 5.5 corrects one argument in a tool call it made six turns ago before replaying the history to the Claude API. The fix is small, but the `tool_use.input` value now differs from what was sent, so the reasoning after that point is lost or the request fails. Changed tool-result text, different image bytes or altered spacing inside a sentence would do the same. The mechanism is the preserved-thinking conversation check, which treats a difference as an edit whenever it is missing from the list of ignored differences.